Every UI component should have a name, role and value: that is criterion 4.1.2, the only entry under the Robust heading. Inputs should carry labels or instructions (3.3.2), errors should be identified and described (3.3.1), and focus should cause no unexpected changes (3.2.1); those three sit under Understandable. Both groups appear in the WCAG 2.1 AA quick reference of accessibility-review, the accessibility audit skill in the Design plugin of Anthropic's knowledge-work-plugins repository.